**Which token does Anthropic's exchange endpoint receive from an AKS pod?**

On the Microsoft Entra path, Anthropic's `POST /v1/oauth/token` is given an access token issued by Entra, and never the token that Kubernetes projects into the pod. The projected token, stored at the path in `AZURE_FEDERATED_TOKEN_FILE`, is signed by the cluster's OIDC issuer. It has to be redeemed at Entra's token endpoint beforehand, where it acts as the assertion in a federated `client_credentials` grant. Redeeming at Entra and then exchanging at Anthropic is the two-hop exchange of Entra Workload Identity on Azure Kubernetes Service (AKS).